**Help me get this straight: in the claude-api skill's eval format, do the PDF a case reads and the file Claude produces get recorded in the same place?**

They go in different places. An input artifact, like the PDF that a case starts from, belongs on that case's row in `results.jsonl`, inside an `attachments` array:

```json
"attachments": [{"kind":"pdf","ref":"baseline/inputs/case_3.pdf","alt":"source doc"}]
```

The skill's full viewer renders these above the first user turn. An output artifact is attached to the turn in the trace file that produced it, not to the results row. The lite report renders neither kind; it links the trace file, and you open the `ref` paths directly.